Instead of copying a long-lived secret into his release pipeline, Marcus wants the pipeline's own signed identity token exchanged for short-lived Anthropic access. A federation rule does this, and he creates one with the Claude API's beta endpoint `POST /v1/organizations/federation_rules`, using an OAuth token with the `org:admin` scope.

```json
{
  "issuer_id": "fdis_01SDCCSbTxrXDpWc1phhtcfK",
  "match": {"claims": {"ref": "refs/heads/main", "repository_id": "123456789", "repository_owner_id": "987654321"}},
  "name": "prod-deploy-pipeline",
  "oauth_scope": "workspace:developer",
  "target": {"service_account_id": "svac_01SDCCSbTxrXDpWc1phhtcfK", "type": "service_account"},
  "workspace_id": "wrkspc_01AbCdEfGhJkLmNpQrStUvWx"
}
```

`issuer_id` says whose tokens are accepted, `match` sets the conditions the verified JWT must satisfy, and `target` is the identity that minted tokens act as. The issuer and service account must already exist in the same organization, or the call returns 400. A duplicate `name` returns 409. `workspace_id` is required unless `applies_to_all_workspaces` is true.